**How Claude Code files what it learns between sessions**

If you correct Claude or confirm an approach in Claude Code, a saved note about it is marked `feedback`. Details of your role, expertise, or working preferences go under `user`. A deadline, work in progress, or a decision that neither the code nor git history reveals is `project`. A pointer to outside information, like a dashboard or issue tracker, is `reference`. Each label is stored in the `type` field of the memory file's frontmatter. Claude writes these notes itself, with no writing on your part, through the feature called auto memory.